**Q: Zoom Video SDK, web. How do I start live transcription?**

Join the session first, then ask the client for a transcription client and call its start method. The live transcription guide in the Zoom plugin, a partner-built Claude plugin in anthropics/knowledge-work-plugins, gets that object with `client.getLiveTranscriptionClient()` after joining. It then awaits `startLiveTranscription()` inside a try/catch block, so that a failure to start is caught and logged:

```javascript
// Get transcription client after joining session
const transcriptionClient = client.getLiveTranscriptionClient();

try {
  await transcriptionClient.startLiveTranscription();
  console.log('Live transcription started');
} catch (error) {
  console.error('Failed to start transcription:', error);
}
```

Live transcription must also be enabled on your Zoom account and available in the session.